With "Let users access the Office Store" turned off in Microsoft 365, an organization may find that admin-deployed add-ins don't show up for its users. A manifest-based deployment works around this. The XML file to use is at https://pivot.claude.ai/manifest-powerpoint.xml, and it should be kept in a secure location after download. That file is the custom manifest for Claude for PowerPoint, the add-in that brings Claude into PowerPoint.